A change that alters how the model reasons deserves more care than a parameter tweak, even when the saving is large. The Anthropic cookbook's worked example shows such a case on the Claude API. Cost came to about half that of the interactive configuration, while the pass rate held less firmly. The architecture decision in question was flattening a tool loop into a single batch request by fetching its inputs in advance.